A `manual` marketplace is one of two conditions for adding a version through the Claude Enterprise Plugins API; the other is that the organization owns the plugin. `POST /v1/organizations/plugins/{plugin_id}/versions` refuses everything else. If a member owns the plugin, the response is `403`. If the plugin sits in a marketplace synchronized from Git, the response is `400`, and the way to update it is to change the repository.